To get audio working on a Linux or Mac machine after an error such as `ImportError: PortAudio library not found`, two system packages need installing. Ubuntu and Debian users take them from `apt-get`:

```bash
sudo apt-get install portaudio19-dev ffmpeg
```

Users of macOS get them through `brew`:

```bash
brew install portaudio ffmpeg
```

These are the commands listed for the voice assistant in the ElevenLabs <> Claude cookbook, part of Anthropic's claude-cookbooks repository, which then has the developer reinstall the Python dependencies.